**Comparison: how other law-student skills relate to exam-forecast**

In Anthropic's claude-for-legal repository, the law-student plugin's exam-forecast skill analyzes a professor's earlier exams and recommends where study effort should go. Four other skills in the plugin are named alongside it. Three take the forecast as input, and one has no use for it.

| Skill | Relationship to the forecast |
|---|---|
| outline-builder | Forecast weights inform outline depth, so heavy topics are treated in more depth |
| flashcards | Forecast-heavy topics get more cards generated |
| irac-practice | Forecast topics become the subject areas for IRAC practice hypos (hypothetical fact patterns) |
| bar-prep-questions | None; bar prep has its own forecast model |

The first three rows differ in what they adjust. Outline-builder changes how deeply a topic is covered, flashcards changes how many cards a topic receives, and irac-practice changes which subjects the practice problems draw on. Bar-prep-questions stands apart because exam-forecast is intended for class-specific finals and describes itself as irrelevant to bar prep.

The forecast also ranks topics for the student directly, in a study emphasis recommendation based on past exam patterns together with current syllabus coverage. Its top tier, Heavy, holds the topics likely to anchor the exam and is assigned 40-50% of study time. Moderate covers supporting topics at 30-40%. Sanity check keeps 10-20% for material that was covered in class but has been under-represented on past exams, just in case it appears.